**How do I make Claude Opus 5.5 think less on simple requests? Our shared client wrapper always sets a `thinking` object.**

Use the effort parameter, which controls thinking depth on this model, and have the wrapper omit the `thinking` field for `claude-opus-5-5`. Claude Opus 5.5 launched on September 22, 2026 with always-on adaptive thinking, so you can adjust how deeply it thinks but you can't disable it. Both of these settings return a 400 error on Claude Opus 5.5:

```
thinking: {"type": "disabled"}
thinking: {"type": "enabled", ...}
```

The second one catches people who expect only the "off" setting to fail. If your wrapper sends either form by default, add a branch that drops the field for this model.